# Decision guide: when research data does not line up

The synthesize-research skill in Anthropic's product-management plugin gives Claude advice for several situations in which user research looks inconsistent. Match the situation below.

**Two data sources disagree.** The skill calls this interesting, since it may reveal different user segments or contexts. It also holds that a finding backed by multiple sources and methods is much stronger than one resting on a single source.

**Interview participants disagree with each other.** Surface the contradiction, because it often reveals meaningful segments. This belongs to cross-interview analysis, done once individual interviews are processed, alongside finding patterns across participants, counting how many mentioned each theme, identifying segments with different patterns, and noting surprises that challenged prior assumptions.

**One participant's words conflict with their actions.** Suppose someone asks for a feature but their workflow shows they never use similar ones. Note the contradiction and look for revealed preferences in actual behavior. The skill weighs behavioral observations above stated preferences because doing and saying often differ.

**A note fits no cluster in an affinity map.** Affinity mapping groups observation notes by similarity. An outlier is interesting, and the skill says not to force every observation into a cluster.

**One cluster has grown too large.** It probably contains multiple themes, so split it. The skill rates the grouping process itself as valuable as the output, since it builds shared understanding.

**A survey average sits near the middle.** Look at the shape of the responses. A 3.5 could come from everyone being lukewarm or from half loving and half hating it. Lots of 1s and 5s (a bimodal distribution) tells a different story than lots of 3s (a normal distribution).